On-call notes at a podcast-ad-placement company say only "log in as admin," and this week's engineer needs the real commands to adjust how automated jobs reach Claude from her terminal.

The Workload Identity Federation (WIF) endpoints of the Claude Platform Admin API need an OAuth token with the `org:admin` scope. With the latest `ant` CLI, she gets one like this:

```bash
ant profile list
unset ANTHROPIC_API_KEY
ant auth login --profile admin --admin
export ANTHROPIC_AUTH_TOKEN=$(ant auth print-credentials \
  --profile admin --access-token)
```

The four commands show her profiles, remove the API key variable, sign in under a separate `admin` profile and export the token. They alter environment variables, so she runs them in a shell kept for administration and sends her Admin API requests from that same shell. The sign-in also makes `admin` the active profile for her other shells, so she notes the asterisk-marked profile to switch back to.